**How to find broken cases in the results of a Claude API eval**

Existing results often reveal defects in an eval's cases or grader. These steps apply to an eval that compares variants of a Claude API application, where a variant is a model, prompt or configuration and each case has a gold answer that serves as the key.

1. **Look for a floor.** If all variants land near 0%, start from the assumption that something is broken. A case bug or grader bug explains such a result more often than an impossible task does.

2. **List the inversions.** Choose two variants where one is clearly stronger, and collect the items on which the weaker one scored higher. Real inversions are much rarer than bugs in the case or the grader, so this list works as a smoke test that shows where to read closely.

3. **Check the age of the key.** For any case that depends on live facts, such as a price, a date, an API response or a library version, find out when the gold answer was last verified. For example, if a case asks for a library's latest version and a new release has shipped since the key was written, the up-to-date response gets graded as wrong.

4. **Repair generated cases at their origin.** When a bad case came from a generation pipeline, treat it as evidence of an upstream problem. Editing or removing that one item leaves other cases with the same flaw in place. Change the generator and produce the set again.